GitHub Secrets is where the Claude Code Action FAQ says API keys belong, and it adds that they should never be hardcoded. A workflow that follows this advice refers to the secret by name and does not contain the key's value. The FAQ's own examples pass the Anthropic key to the action's `anthropic_api_key` input in this form:

```yaml
- uses: anthropics/claude-code-action@v1
  with:
    anthropic_api_key: ${{ secrets.ANTHROPIC_API_KEY }}
```